**Since message threads are supposedly never written to disk, they count as zero data retention, right?**

No. Message threads, a Messages API beta (header `message-threads-2026-08-12`) that keeps a conversation on the server between turns, are not eligible for zero data retention (ZDR).

The storage detail you heard is accurate: the API never writes a thread to durable storage. It keeps the thread in memory, encrypts it under a server-managed key, and deletes it within 1 hour of its last use. None of that makes the feature ZDR eligible.

The ineligibility is confined to threads themselves. Using them has no effect on your use of other features that are ZDR eligible.